**Which Redo skill fits the request? A decision guide**

The Redo plugin on the Claude marketplace lets merchants manage returns, analytics and the rest of their Redo store from Claude. It includes two skills, redo-analytics and redo-process-return. Each skill has a "Use when" description that names the merchant requests it is for, and comparing a request with those descriptions shows which skill applies.

**Is the merchant asking for numbers about the store?** That request belongs to redo-analytics. Return rates, refunds, exchanges, top returned products, trends over time and custom reports are the examples given in its description. It is also the skill for a merchant who wants to save, schedule or export.

**Does the merchant want something done to a return?** That request belongs to redo-process-return. Its description names seven actions: accept, reject, refund, restock, approve, close and reopen. The skill covers finding the return and confirming each item.

**Is the merchant asking why a return can't be processed?** This is a question and not an action, but it is listed under redo-process-return.

Refunds appear in both descriptions, as a figure in one and as an action in the other. The table shows how similar-sounding requests divide.

| Merchant's request | Matching skill |
|---|---|
| See numbers on refunds | redo-analytics |
| Refund a return | redo-process-return |
| See the top returned products | redo-analytics |
| Restock a return | redo-process-return |
| See the store's return rate | redo-analytics |
| Reopen a return | redo-process-return |